**Migration checklist time. My app uses fast mode, an OpenAI-compatible endpoint and an MCP server inside our private network. Which of these survive a move to Claude Platform on AWS?**

None of the three works as it stands. Fast mode is not available on Claude Platform on AWS, and neither are the OpenAI-compatible API endpoints. The platform uses the Claude API endpoints, so that part of your code has to call something like the Messages API.

As for the private server, MCP tunnels are not currently available on this platform, and only MCP servers exposed over the public internet are supported. A server that can be reached solely from inside your network doesn't meet that condition. These items are exceptions to the feature parity that Claude Platform on AWS otherwise has with the first-party Claude API.